# Two Ways to Review Business Rules in Code Modernization

The Code Modernization plugin for Claude Code extracts business rules from legacy code and lets a person review them. Two commands with similar names do this, and they are different things.

| | `/modernize-review-pane` | `/code-modernization:modernize-review` |
|---|---|---|
| Kind | Command of the early-access live progress pane | Plugin command |
| Presentation | Review deck of rule cards in the band above the prompt | Pop-up questions |
| Works without the pane | It is a pane command | Yes |

The pane command has the form `/modernize-review-pane [flagged|p0|all] [filter]`. Its default, `flagged`, selects the P0 rules that have a defect, a note for an SME (subject-matter expert), or less than High confidence. The optional filter matches an id, a domain, a title or a cited file.

Input also differs within the pane feature itself. The deck's digit hotkeys work in the band above the prompt, from an empty prompt. The pane's buttons, including **review rules**, which opens the same deck, are pressed by clicking, or by `ctrl+x tab` to hand the pane the keyboard, followed by Tab and Enter.

Whether that button is in view depends on the pane being open, which the `panel` option governs. Under `auto`, the default, the pane opens by itself and a show bar is drawn while it is hidden. Under `command`, it opens only when the button or `/modernize-panel` asks. Under `off`, it is neither opened nor replaced by the bar.